**Downside of chaining ticket classifiers on the Claude API? And which model?**

Latency. In a hierarchical setup, a ticket passes through a top-level classifier and then a sub-classifier, and multiple classifiers can increase response time. Anthropic therefore recommends building this approach on Haiku, its fastest model.

The Python SDK example in Anthropic's ticket routing guide uses `claude-haiku-5-5`. Here `classification_prompt` stands for the prompt of one classifier in the tree:

```python
import anthropic

client = anthropic.Anthropic()
classification_prompt = "..."  # prompt for this level, including the ticket text

message = client.messages.create(
    model="claude-haiku-5-5",
    max_tokens=2048,
    output_config={"effort": "low"},
    messages=[{"role": "user", "content": classification_prompt}],
)
```

You accept the extra latency in exchange for more targeted prompts on each branch.